Claude Opus 5.5 is the one model listed for per-message effort on every platform that has the feature. Per-message effort is the beta Messages API capability that changes effort mid-conversation with a `system` message carrying `output_config.effort`. For Claude Opus 5.5 it is listed on the Claude API, Claude Models on Google Cloud (Anthropic managed and Google managed), Microsoft Foundry (hosted on Anthropic and hosted on Azure), Amazon Bedrock, Amazon Bedrock (`bedrock-runtime`) and Claude Platform on AWS.